**Q: Why do MCP tunnels use TLS twice? Seems redundant.**

The two TLS layers guard against different threats, and there is a third layer too. Every request through an MCP tunnel on Claude Platform (research preview) is protected by three independent layers:

1. **Outer mTLS** between Anthropic and the transport provider, with IP validation, keeps unauthorized clients from reaching the tunnel.
2. **Inner TLS** from Anthropic's back end to your proxy stops the transport provider or any network intermediary from inspecting payloads.
3. **OAuth** on each Model Context Protocol (MCP) server prevents unauthorized use of MCP tools by traffic that is already authenticated to the tunnel.